**Checking what a model supports before a job runs**

A nightly script is about to send a large workload to Claude Opus 5.6, and its author wants the script itself to confirm what the model supports and how far its limits go. No person has to read a specifications table for this, because Claude Platform exposes model limits and capabilities to code. The feature that does so is the Models API, and its list endpoint is described at https://platform.claude.com/docs/en/api/models/list.